An architecture firm's specification reviewer runs on Claude Opus 4.6, and a partner assumes every current Claude model is cheaper than a legacy one. The developer was about to trial Claude Fable 5.2 under that assumption.

Claude Fable 5.2 costs more. At $8 input and $40 output per million tokens, it has the highest base price in the current lineup, above the $5 / $25 of Claude Opus 4.6. A trial with 1 million input tokens and 100,000 output tokens costs $12 on Claude Fable 5.2 and $7.50 on Claude Opus 4.6 at base rates.

One setting carries over: both models default to `high` effort on the Claude API, effort being the parameter that steers thinking. The reliable knowledge cutoff moves from May 2025 to June 2026 on Claude Fable 5.2.